Is the customer blocked, is this production, and how many users are affected? Those urgency signals are one of five items to pull from a ticket before it is categorized. The others are the underlying problem, the exact behavior or error observed, who the customer is (including any account details, plan level or history), and whether they seem frustrated, confused, matter-of-fact or escalating. Claude is instructed to gather all five in "Parse the Issue," the first step of the ticket-triage skill in Anthropic's customer-support plugin.